**Fetching one day of Claude Code metrics from a shell**

To pull an organization's Claude Code usage for a given UTC day from a terminal, a curl command needs the date in `starting_at` and an `Authorization: Bearer` header carrying the API key. An `anthropic-version` header may be added, but this endpoint lists it as optional. Put together, these pieces form a request to the Claude API's beta Get Claude Code Usage Report endpoint:

```bash
curl -G https://api.anthropic.com/v1/organizations/usage_report/claude_code \
    -H 'anthropic-version: 2026-10-21' \
    -H "Authorization: Bearer $ANTHROPIC_API_KEY" \
    -d 'starting_at=2026-07-01'
```